**I want people search, so I put only `People.Read` in the `scope` field of the local Microsoft 365 connector for Claude Desktop. That gets added on top of the defaults, right?**

No, your list replaces the defaults. Once `scope` is set in the `managedMcpServers` entry, the connector requests exactly what you listed plus `User.Read` and `offline_access`, which are always included. With your entry, it would request only `People.Read`, `User.Read`, and `offline_access`.

To add an optional read scope or a write scope, also list each standard scope that you want to keep, such as `Mail.Read`, `Calendars.Read`, or `Files.Read.All`. The field is labeled **Access** in the admin console and the in-app configuration window.

Every scope that you list must also be consented on the connector's app registration. Keep the two lists in sync.